**A former teammate built some handy plugins we'd like to find. My query came back 200 with zero results, so she had none, correct?**

Not necessarily. With the Claude Enterprise Plugins API, you find one member's plugins by passing that member's ID, prefixed `user_`, as `owner_user_id` to `GET /v1/organizations/plugins`. The filter keeps working after the member leaves the organization, so her departure doesn't explain the empty result. A wrong ID could explain it: an `owner_user_id` that matches nothing in your organization returns an empty page rather than an error, and `marketplace_id` behaves the same way. Check the ID before concluding anything. Filters also combine with AND, so remove any others that might be excluding her plugins. The key needs the `read:plugins` scope.